**Glossary: Names and Numbers in the Law&Company Case Study**

These entries follow Anthropic's customer case study on Law&Company, a South Korean company that regards AI as key to democratizing legal services in its country.

**SuperLawyer.** Law&Company's Claude-powered AI legal assistant. It converted free users to paid ones at a rate of 60.2% and recorded 79.1% second-month retention.

**1.7x efficiency.** The reported gain for lawyers using SuperLawyer, described as 25 minutes saved per hour of work. Over the first 180 days, legal teams saved more than 2.3 million collective work hours. One partner attorney with 15 years of experience said that tasks once requiring 3 hours to 2 days took minutes.

**Modularization of case handling.** A solo practitioner's phrase for what SuperLawyer enables. The lawyer compared it to a single developer who, using Claude, can be as effective as a team of 10 junior developers.

**LawTalk.** Law&Company's legal portal, which had 1.3 million monthly visitors. The company planned to extend Claude's capabilities to it.

**Big Case.** Law&Company's legal information service, also named in the plan to bring Claude to the wider product suite.

**Park Young Sa.** A publisher described as South Korea's leading legal publishing house. Law&Company secured an exclusive supply contract with it, intending to use expert legal content to improve the quality and reliability of responses.

**Citation appropriateness evaluation.** A feature that Law&Company implemented to mitigate AI hallucination.